A toy maker's developer considered asking coworkers to keep sending Claude messages so that the recovered screening server would get noticed. His server examines only uploaded design files and returns an error for anything else.

Extra messages won't help. Inference hooks, available to Claude Enterprise organizations, stops contacting an AI security server once sustained failures trip its circuit breaker, and Anthropic then probes for recovery without any user request. The checks start 3 minutes after the trip. At most about once per minute, Anthropic sends a test request in the background, and it continues until the server returns a valid allow or deny verdict, provided the Inference hooks settings stay unchanged.

The real obstacle is his error response. The test request is a prompt, so a server built only for file checks (beta) must answer it with a valid verdict too. Otherwise the breaker stays tripped.